**`max_wait_seconds` is information, not enforcement**

`max_wait_seconds`, a field of the Claude API's wait tool for async tools, is passed on to Claude and nothing more: the API doesn't enforce it. The same goes for `timeout_seconds`, an optional input that Claude may set on a single `wait` call and that the API doesn't act on. Your application keeps the clock, using whichever value is smaller. When both are absent, the wait has no limit, so consider setting one yourself.